**We upgraded to the new version of projects and now my teammate with edit access can't tag one. An older upgraded project also has no tags. What changed?**

The new version of Claude projects, in beta, has its own tagging limits on Claude Enterprise. Only the project's creator or an Admin API key can tag a project there, so edit access alone isn't enough. Projects protected with trusted devices can't be tagged yet at all. Upgrading a project copies its tags, but projects upgraded on or before November 30, 2026 may need their tags added again. For such a project, have the creator re-add them, or set them through the Admin API (also in beta) using the `chan_` ID from the project's URL.